Resizing a Zoom App's panel, whether expanding or collapsing it, is done in the Zoom Apps SDK with `expandApp({ action })`. Displaying a notification in Zoom calls for `showNotification()`. Entering immersive or camera mode means starting the Layers API, the SDK's interface for custom video layouts and virtual camera overlays, and the method that starts it is `runRenderingContext()`. These descriptions come from the common APIs table for `@zoom/appssdk` in the zoom-apps-sdk skill of the partner-built Zoom plugin.